**Where the linker looks, and what it links, for a Linux Zoom meeting app**

So that the linker can locate the SDK's libraries, the build adds `lib/zoom_meeting_sdk`, `lib/zoom_meeting_sdk/qt_libs` and `lib/zoom_meeting_sdk/qt_libs/Qt/lib`, each under `${CMAKE_SOURCE_DIR}`, as link directories. The SDK itself is attached with `target_link_libraries(meetingSDKDemo meetingsdk)`. Further calls of the same kind add pthread, curl, glib-2.0, gcc_s, gcc, `${GLIB_LIBRARIES}` and `${GIO_LIBRARIES}`. This arrangement is from the Zoom Meeting SDK CMakeLists.txt template in the Linux reference of the partner-built Zoom plugin, in anthropics/knowledge-work-plugins.